**Q: Our pipelines mix claude-haiku-5-5 and claude-sonnet-5-6. Does Anthropic's pattern for retrying refused batch requests cover those, or just the Opus line?**

Both are covered. The pattern, which finds requests in a Claude Message Batch's results that ended with stop reason `refusal` and sends them to another model in a second batch, lists twelve supported models:

- **Fable:** `claude-fable-5-2`, `claude-fable-5-1`, `claude-fable-5`
- **Mythos:** `claude-mythos-5-2`, `claude-mythos-5-1`, `claude-mythos-5`
- **Opus:** `claude-opus-5-6`, `claude-opus-5-5`, `claude-opus-5`
- **Sonnet:** `claude-sonnet-5-6`, `claude-sonnet-5-5`
- **Haiku:** `claude-haiku-5-5`

Your two models appear in the Sonnet and Haiku rows. Anthropic's Python example names `claude-opus-4-8` as the model that receives the retried requests.